**In MCP governance, do the Core Maintainers have the last word on deprecating and removing features?**

They make the decisions, but a veto sits above them. SEP-2596 (created 2026-04-17), the Model Context Protocol's feature lifecycle and deprecation policy, assigns four actions to the Core Maintainers, each under the governance decision process. They approve deprecation SEPs, approve extension or restoration SEPs, approve expedited removals (a shortened window for an active security risk), and decide removals during release preparation.

Lead Maintainers retain veto authority over each of these approvals, as they do for all Core Maintainer decisions. Proposing and sponsoring are separate roles: any contributor can propose a deprecation, extension or restoration, and a Maintainer or Core Maintainer sponsors it.